**Q: I'm budgeting for next year. If our developers ship far more code with AI, our security scanning bill goes up too, correct?**

Correct, according to Anthropic Deputy CISO Jason Clinton. In his July 21, 2026 article on Anthropic's AI-native software development lifecycle, he notes that most scanning approaches, whether agentic or deterministic, are consumption based. Costs will increase as code throughput increases, and each team will need to decide what level of coverage is appropriate for it.

Anthropic accepts that its own scanning costs will grow as code velocity increases, but it anticipates that unit cost will fall. Clinton's reasoning is that models today are much better at coding than all models from a few years ago, and Anthropic expects that pattern to continue.